A florist named Ingrid has received her first bill from a grower she has never paid before. The grower is not in her books, and the bill prints bank details and a phone number.

When no ledger record exists, the ap-processor skill in Anthropic's Small Business plugin tells Claude to propose creating one with the bill's remit-to details, which say where payment goes, and to ask the owner. Bank or remit-to details on a first bill are confirmed by phone before the record is created. The number must be one that the owner sources themselves, not one taken from the bill. The skill cites `../../../shared/untrusted-content.md` for this rule.

Ingrid finds the grower's number independently and calls to confirm. The skill also notes that a vendor created by mistake becomes a cleanup job for the bookkeeper later.